**Stopping a build when a tool goes missing**

Lena's travel app depends on a tool named `get_weather` from an MCP (Model Context Protocol) server. Last month a refactor dropped the tool and nobody noticed until users complained. She wants the build to go red if the server is down or the tool is absent.

One run of the MCP Inspector CLI covers both cases. It lists the server's tools as JSON, and `jq -e` checks that the name appears:

```bash
set -euo pipefail

mcp-inspector --cli --config ./ci-servers.json --server my-server \
  --stored-auth-only --method tools/list --format json \
 | jq -e '.result.tools | map(.name) | index("get_weather")' > /dev/null
```

The `--config` and `--server` flags pick a named server from a file. The `--stored-auth-only` flag keeps the job from starting interactive OAuth: it uses stored tokens or fails immediately with `auth_required`.